"Connectors: put Claude to work in the tools you use every day," the Anthropic and Andela webinar scheduled for December 18, 2026, planned live demos on everyday work. They included finding the emails still waiting on the user's reply and turning a daily spreadsheet into a report, and all demo data was fictional. Attendees were also set to take home a one-week challenge: putting a connector, a link between Claude and a tool such as email or files, to work on a task of their own.